The beta batch path of the Claude Java SDK, `client.beta().messages().batches()`, comes with three companion changes. Message Batches are Messages API requests that Claude processes asynchronously, and one that needs a beta feature imports `BatchCreateParams` and `BatchResultsParams` from `com.anthropic.models.beta.messages.batches`. Its result types carry a `Beta` prefix, as in `BetaMessageBatch`. The beta name itself is passed to `.addBeta(...)` on the outer `BatchCreateParams` builder. Below, `betaName` holds the beta's string and `request` is a built `BatchCreateParams.Request`.

```java
import com.anthropic.models.beta.messages.batches.BatchCreateParams;

BetaMessageBatch batch = client.beta().messages().batches().create(BatchCreateParams.builder()
    .addBeta(betaName)
    .addRequest(request)
    .build());
```